**Q: Claude Code in auto mode wants to read a file outside my project folders. I'm fine with this one file, but I still want a heads-up for the next one. Can I approve just this read?**

Yes. Choose "Yes, but ask again next time". Claude Code 2.1.284 (September 28, 2026) added that answer to the prompt that auto mode shows before a read outside the working directories. Picking it allows the single read in front of you, and Claude Code still asks you about later reads outside those directories. Say Claude needs one config file from a neighboring folder: you let that read through, and the next outside read brings the prompt back. If the answer is missing from your prompt, run `claude --version` and check for 2.1.284 or later.